**Clearing out stale reasoning in a long agent session**

*Our coding assistant runs dozens of turns. On Haiku 4.5 old reasoning seemed to vanish on its own. Does Claude Haiku 5.5 clean up the same way?*

It doesn't, and the difference shows up in your input token counts. Claude Haiku 4.5 keeps only the latest turn's thinking blocks in context. Claude Haiku 5.5 keeps the thinking blocks from earlier turns as well, and they add input tokens to later requests. Because adaptive thinking is on by default for Claude Haiku 5.5, plan for this even if your requests never set `thinking`. The feature for removing the older blocks is thinking block clearing.